**Issuer of Claude Tag identity tokens**

The issuer for Claude Tag identity tokens, the short-lived tokens Claude presents to your OAuth 2.0 server, is `https://identity.anthropic.com/agents`. An authorization server that verifies these tokens must match this value exactly. The OpenID Connect (OIDC) discovery document for the issuer is published at this address:

```text
https://identity.anthropic.com/agents/.well-known/openid-configuration
```